**Will early requests be covered once recording begins?**

*We'll turn on EFS in a workspace that's already serving customers. I figured that after the startup delay, Access Transparency would cover everything, including the requests sent right after the switch.*

Those early requests may never be covered. Access Transparency is the Compliance API record of access to your data by Anthropic personnel, and turning on Enterprise Frontier Safeguards (EFS) turns it on for that workspace. If the workspace already carries traffic, requests sent soon afterward can remain uncovered for the whole time they're kept. Moving the traffic to a new workspace avoids this lasting gap, though recording there can still start up to 2 hours late. The rule applies on Claude Platform, Claude Platform on AWS, and Claude Models on Google Cloud (Anthropic managed).